PaidSync, a plugin that connects Claude to a user's own ad accounts, appears in the Claude marketplace under three categories: Marketing, APIs and Finances. Its developer tier is Verified. A Verified plugin comes from a developer whose identity Anthropic has verified. The listing names the maker of the plugin as PaidSync.